A freelance developer, Ogechi, has two requests on her desk. A bakery wants a public page with opening hours and a menu. An accounting firm wants staff to discuss expenses with an assistant in Claude Desktop and click through the items during that conversation. She wonders whether both should use the same approach.

They shouldn't. MCP Apps, interactive interfaces that Model Context Protocol (MCP) servers return into the chat, bring four properties: context preservation, bidirectional data flow with the server's tools, integration with the host's connected capabilities, and the security guarantees of a sandboxed iframe. The bakery page gains nothing from these, so a regular web app might be simpler. The accounting firm wants tight integration with an LLM-based conversation, and for that goal MCP Apps are a much better tool.